**Letting an AI assistant manage a Stytch Project**

Someone who wants an AI assistant to handle a Stytch Project's Redirect URLs, Email Templates and other items programmatically can find a marketplace listing for that job. The component that does the work is the Stytch MCP Server, a server that gives assistants a set of named tools to call. It comes with the Stytch plugin in the Claude marketplace, whose page carries the line "Manage your Stytch Project" and an "Add to Claude" link.